Two colleagues at a nonprofit theater disagree about their next Reddit campaign. Dmitri wants to change the image, the headline and the audience all at once, while Lucia points out that they have not agreed on what success would look like or how to measure it.

One skill addresses both halves of the argument: reddit-ads-objectives-experiments, from the Reddit Ads Optimizer – Automations.app plugin in the Claude marketplace. The listing says that it chooses a measurable Reddit Ads objective and drafts a one-variable comparison.

The measurable objective answers Lucia's concern, since it gives the campaign a goal that can be measured. The one-variable comparison narrows Dmitri's plan, since only one of his three changes would differ between the versions being compared. The comparison comes as a draft, in keeping with the listing's description of the plugin's nine skills as read-only. They can use it after adding the plugin to Claude.